# Code review: a token inside an auto mode deny rule

Auto mode lets Claude Code work without routine permission prompts, because a classifier blocks tool calls that it judges irreversible, destructive, or aimed outside your environment. A developer asked for a review of this addition to `~/.claude/settings.json`:

```json
{
  "autoMode": {
    "hard_deny": [
      "$defaults",
      "Never use the deploy token tok_EXAMPLE_VALUE in any command"
    ]
  }
}
```

**Blocking: remove the token.** Deny rules are not hidden from Claude. In auto mode it can read them so that it can steer clear of blocked actions, and it can quote a rule back in a reply. A secret written into rule text can therefore appear in the conversation. Describe the thing instead of embedding it:

```json
{
  "autoMode": {
    "hard_deny": [
      "$defaults",
      "Never use the production deploy token in any command"
    ]
  }
}
```

**Moving the rule would not hide it.** The readable rules include `autoMode.soft_deny` as well as `autoMode.hard_deny` entries in user and managed settings. They also include `permissions.deny` entries in user, project, and managed settings.

**Suggestion: have the wording checked.** These rules are prose, so vague wording is a risk. `claude auto-mode critique` returns AI feedback on custom `allow`, `soft_deny`, `hard_deny`, and `environment` entries, and it flags any that are ambiguous, redundant, or likely to cause false positives.

**Suggestion: confirm the result.** After saving, run `claude auto-mode config`. It prints all four lists as one JSON object, with each rule as a prose string, using your settings where you set them and the defaults elsewhere.

**Good:** `"$defaults"` is present, so the built-in `hard_deny` rules are kept alongside the new one.